**Deciding whether members can use the Claude mobile apps**

An organization that wants to limit how its members reach it from the Claude mobile apps can restrict that access or block it. This control belongs to Owners, and it is available on Team and Enterprise plans. To use it, an Owner opens Organization settings and picks a value in the menu named Mobile app restriction.